**Q: What are the image size limits on Claude Opus 5.6? I have 1,568 px in my head.**

That number belongs to Claude Opus 4.6, 4.5 and 4.1. Claude Opus 5.6 supports high-resolution images automatically, with higher limits:

| Limit | Claude Opus 4.6, 4.5, 4.1 | Claude Opus 5.6 |
|---|---|---|
| Long edge | 1,568 pixels | 2,576 pixels |
| Visual tokens | 1,568 | 4,784 |

Update any code that rescales point or bounding-box coordinates so it uses the higher limits, because the lower ones can give wrong coordinates. Watch cost too: a full-resolution image can use about three times as many tokens as it did on those older models.